**Debugging which Claude Tag model setting really applies to a Slack channel. The Terraform data source shows what the channel stores, which isn't the full picture. Any flag for that?**

Yes. Add this argument to the `anthropic_beta_claude_tag_slack_channel` data source:

```hcl
include_inherited = true
```

With it, the data source reads the settings that apply once inheritance is taken into account, in place of the ones stored on the channel. That matters when the channel stores no value for a setting such as `model` and inherits it. The data source for one workspace, `anthropic_beta_claude_tag_slack_workspace`, accepts the same argument and then returns the workspace's settings after inheritance. Both depend on the Claude Tag API, which is in beta and limited to Claude Enterprise organizations.